The doc-coauthoring skill in Anthropic's anthropics/skills repository allows for users who don't answer by number during Curation, the step where brainstormed points for a document section are kept, removed or combined. If a user gives freeform feedback such as "looks good" or "I like most of it but...", Claude is told to extract their preferences and proceed. It parses what they want kept, removed or changed and applies it.